A food-truck operator's back-office program fetches a menu file from Claude Platform and should leave it at a fixed location, where the label printer picks it up. Last week's copy is usually still there, so the developer added code to delete it first, plus a manual read-and-write loop.

Both pieces collapse into one call. With the Anthropic Java SDK, `client.files().download(params)` returns a binary `HttpResponse`. Open it in try-with-resources and copy its body to the destination:

```java
import com.anthropic.core.http.HttpResponse;
import java.nio.file.Files;
import java.nio.file.Paths;
import java.nio.file.StandardCopyOption;

try (HttpResponse response = client.files().download(params)) {
    Files.copy(
        response.body(),
        Paths.get(path),
        StandardCopyOption.REPLACE_EXISTING
    );
} catch (Exception e) {
    throw new RuntimeException(e);
}
```

Here `params` is the download's params object and `path` is the printer's pickup location. `StandardCopyOption.REPLACE_EXISTING` replaces last week's menu, and try-with-resources closes the response afterwards.